"Where to go next" closes the building-blocks README in Anthropic's cwc-workshops repository, following the six programs of the Code with Claude code-along. It lists seven further topics: search results as content blocks, with citations back; structured outputs; Agent Skills in the API; the MCP connector; prompt caching; Message Batches; and the Claude Agent SDK. According to the README, everything sits on the same API, each topic is worth twenty minutes, and the tool use docs are the place to start.